Marcus supports a logistics company's analysts on Claude Desktop on 3P. He wants their homemade session scripts gone, while one internal plugin's check keeps firing. Both are hooks, which run at set points in a session, and one Claude Code `managed-settings.json` can stop the first kind and keep the second:

```json
{
  "parentSettingsBehavior": "merge",
  "allowManagedHooksOnly": true,
  "extraKnownMarketplaces": {
    "acme-internal": {
      "source": { "source": "git", "url": "https://git.acme.example.com/claude-plugins.git" }
    }
  },
  "enabledPlugins": {
    "prompt-guard@acme-internal": true
  },
  "env": {
    "CLAUDE_CODE_SYNC_PLUGIN_INSTALL": "1"
  }
}
```

`allowManagedHooksOnly` turns off users' hooks, and the plugin's hooks survive because these same settings install and enable it. Marcus replaces `acme-internal` with the `name` in his marketplace's `marketplace.json`, and `prompt-guard` with the plugin's name in that file. The plugin's files stay in the marketplace repository under a relative `source` path. If Claude Code can't clone the marketplace, the session continues without the plugin's hooks and the conversation doesn't say so.